**Will a click overlap the navigation before it?**

It won't. If Claude writes `navigate` and then `left_click`, the toolset runs them one after the other in that order, and a failed `navigate` stops the toolset's later calls for that turn. This sequencing in the beta browser and computer toolsets (Python and TypeScript SDKs) holds even when calls begin mid-stream. The tool runner option that allows that, early start, is set with `stream` and `run_tools_eagerly` (TypeScript: `runToolsEagerly`).